Marta's architecture firm wants designers to present drawings from their desktops in a custom browser call, with clients watching. She needs code for both directions. The Zoom plugin's video-sdk/web skill treats them as separate use cases in the Zoom Video SDK for Web.

For the client who watches, the app uses `startShareView()` together with the `active-share-change` event, because the SDK is event-driven and the app must listen for events. For the designer who presents, the app uses `startShareScreen()`, and it checks `isStartShareScreenWithVideoElement()` to pick the correct element type for the share.

Patterns for both methods are in the skill's `examples/screen-share.md`, while `examples/event-handling.md` covers the event that the receiving side needs.